**Postmortem: the support ticket with half a description**

*An illustrative incident in an agent built on `claude-opus-5-6` and the Claude API.*

**Setup.** The agent had a `create_ticket` tool marked `strict: true`. Strict tool use is the part of structured outputs that holds a tool call's input to the tool's JSON schema. The dispatcher ran every tool call it found in a response, provided the input passed local validation.

**Symptom.** One ticket was filed with a description that ended mid-sentence.

**Cause.** The conversation had reached the context window limit. At that limit, at a stop sequence, or at a refusal, a response can retain a cut-off call as long as the call matches its schema. A partial string is still a string, so validation passed although the value was incomplete.

**Related finding.** Early stops can also remove calls. A strict call that fails to match its schema is omitted, and so are the calls after it. On a stream, that call's block can stay open, so a consumer shouldn't assume every block closes.

**Why error handling missed it.** The dispatcher never read `stop_reason`. Watching HTTP status wouldn't have been a substitute: a safety refusal, for example, arrives with status 200 and `stop_reason: "refusal"`. Its tokens are billed, and its message takes precedence over the schema, because Claude keeps its safety and helpfulness properties with structured outputs.

**Fix.** The dispatcher now parses strict tool input and runs tools only when `stop_reason` is `tool_use`. The JSON output path got the matching rule and parses only on `end_turn`.